**In Anthropic's data engineering webinar, Claude only diagnoses the broken pipeline and remediation is out of scope, correct?**

No, remediation is covered too. Anthropic's "Claude Code for Data Engineering" webinar pairs two skills in one lesson. The first is analyzing a data pipeline failure with Claude in the role of investigator. The second is orchestrating "class-wide remediation" through Claude, a fix that reaches across a class of problems and goes beyond the single failure that was investigated. Anthropic lists the topic as "How to analyze a pipeline failure with Claude as the investigator and orchestrate class-wide remediation through Claude."